**Fonts for diffs, code blocks, and tool output in Claude Code for VS Code**

Code blocks and tool output in the Claude Code chat panel in VS Code take their font from `chat.editor.fontFamily`. The pixel size of diffs comes from a separate setting that needs Claude Code v2.1.300 or later, `chat.editor.fontSize`. That size setting reaches further while New Look, the extension's design setting, is on: the size you enter then covers code blocks and tool output as well as diffs. VS Code's built-in chat is styled by these settings too.